Flume, a Claude marketplace plugin for ceramic and porcelain tile and vinyl flooring, lists four kinds of output that help in choosing a product: shortlists, product specs, information on where each product can go, and instant quotes. The quotes carry a geographic condition, since they are offered for ZIP codes in the contiguous US.